File uploads and downloads, streamed responses and retried error responses have something in common in the Anthropic TypeScript SDK: their bodies stay out of the logs. From a stream, only an event that the SDK fails to parse gets logged. No higher verbosity brings these bodies back, since the omissions apply at the top log level, `'debug'`, where most other request and response bodies are recorded.